# Two cost effects of `"drop_block"`

`"drop_block"`, the `thinking.block_binding.prefix_mismatch_behavior` value under the beta `thinking-binding-controls-2026-08-01`, makes the Claude API discard thinking blocks that fail the prefix check. On models with preserved thinking, such as `claude-opus-5-5`, Claude can then use more output tokens to rebuild reasoning it can't read anymore. The prompt cache is also invalidated from the first dropped block onward. Code that changes something every turn loses the earlier thinking every turn, repeating the increase. Run evals on your own workload before depending on it.